**Q: I've held off running the standup command in the Slack plugin because I figure it posts straight to my team channel. Doesn't it?**

It doesn't. In the partner-built Slack plugin in anthropics/knowledge-work-plugins, the final step of the `standup` command tells Claude to present the finished standup to you for review. At that point you can edit it, adjust it, or ask Claude to post it to a specific Slack channel. Posting is therefore something you request, naming the channel you want. The earlier steps only gather and format material: reading your profile, searching your recent messages, reading threads and laying out the Done, Doing and Blockers sections.